Marta runs IT for an engineering firm where laptops arrive with all kinds of proxy settings. Some point at an old server, some are empty, and contractors change theirs. She wants Claude's traffic to take one route no matter what each machine says.

In Claude Desktop on 3P, she can pin a proxy from managed configuration by setting one of two keys: `egressProxyUrl` for a fixed proxy address, or `egressProxyPacUrl` for a PAC (proxy auto-configuration) script. The pin applies regardless of the OS settings to the app, to the agent (the Claude Code engine behind sessions), and, on macOS and Windows only, to the sandboxed shell where the agent's commands run.

She should check versions first. Pinning requires Claude Desktop 1.44121.1 or later. Earlier releases ignore both keys and keep following the OS proxy settings.